A build engineer packages Claude apps gateway, the service that signs Claude Code users in and forwards their model requests, with a plain `docker build`. The push succeeds, but Cloud Run won't accept the image.

Two flags were missing. Cloud Run requires linux/amd64, so the build needs `--platform=linux/amd64`. It also needs `--provenance=false`, which avoids a buildx OCI image index that Cloud Run rejects. The image should be built from the `linux-x64` glibc binary. She creates the Artifact Registry repository, rebuilds and pushes:

```bash
gcloud artifacts repositories create claude-gateway \
  --repository-format=docker --location="$REGION"
gcloud auth configure-docker "${REGION}-docker.pkg.dev" --quiet

docker build --platform=linux/amd64 --provenance=false \
  -t "${REGION}-docker.pkg.dev/${PROJECT_ID}/claude-gateway/gateway:<version>" .
docker push "${REGION}-docker.pkg.dev/${PROJECT_ID}/claude-gateway/gateway:<version>"
```

`REGION` and `PROJECT_ID` are shell variables holding her Google Cloud region and project. The gateway pulls this image from Artifact Registry at deploy time.